To prove who is calling when creating a Claude message on Microsoft Foundry, the curl example passes a key in one request header. It does not use a bearer token, as the Google Cloud examples do, or AWS SigV4 signing, as the Amazon Bedrock example does. The key comes from `$ANTHROPIC_FOUNDRY_API_KEY`, and the header that carries it is named `api-key`:

```bash
-H "api-key: $ANTHROPIC_FOUNDRY_API_KEY"
```